A coding tutor's main agent may read `example.com` and `example.org`. The developer wants a beginner-level helper agent to stay off the advanced material at `api.example.com` without retyping the main agent's list.

On Claude Managed Agents (beta, header `managed-agents-2026-04-01`), a helper listed in the `predefined_agents` list of `subagents` has two ways to tighten `web_search` or `web_fetch`. If it sets `blocked_domains` to `api.example.com`, it keeps the `allowed_domains` of the session's agent and blocks that host within them. The helper still reaches `example.org` and the rest of `example.com`, which suits this tutor.

If it sets its own `allowed_domains` instead, it reaches only hosts covered by both its list and the session agent's list. Listing `docs.example.com` leaves just that host and its subdomains, since the main agent's `example.com` covers them. A single tool entry takes one list or the other, never both.